**Local stdio servers in Claude Code: from registration to exit**

Among the ways Claude Code connects to Model Context Protocol (MCP) servers, stdio is the local one. A stdio server is a process on the user's own machine, which makes it ideal for custom scripts and for tools that need direct access to the system.

Registration uses `claude mcp add [options] <name> -- <command> [args...]`. The Airtable server shows the pattern in full:

```bash
claude mcp add --env AIRTABLE_API_KEY=YOUR_KEY --transport stdio airtable \
  -- npx -y airtable-mcp-server
```

This line has two halves, divided by the double dash. To the left of `--` are the server's name and the options that belong to Claude Code, such as `--transport`, `--env` and `--scope`. To the right is the command that launches the server, together with its arguments, and Claude Code hands that part over without altering it. The divider matters most when the server has flags of its own. In `python server.py --port 8080`, the `--port` flag is meant for the script, and without `--` in front of the command Claude Code would try to interpret it as one of its own options.

The process ends when Claude Code disconnects it, for instance at the close of a session, and the procedure varies by operating system. On Windows, Claude Code first closes the server's stdin. If the process is still alive 300 milliseconds afterward, Claude Code ends the server's process tree. macOS and Linux use signals: `SIGINT` comes first, `SIGTERM` follows if the process is still running after 100 milliseconds, and `SIGKILL` arrives 400 milliseconds after that.